New hires in the water quality lab keep ending up in the wrong Claude workspace when they first sign in. Aisha, who administers the agency's deployment, has been scanning the list of workspaces for a control that decides who goes where, and she can't find one.

She is on the wrong page. In Claude for Government, the tenant Organizations page lists organizations (workspaces with their own users, seats, spend caps and product settings) and lets a tenant administrator add them, but it does not control which organization a user joins. That is set with the routing rules on the Identity and access page. Aisha adds a rule there so the lab's people are placed in the lab's organization when they sign in or are provisioned. A rule can also move the hires who already landed in another organization.